**A valid Claude Code keybinding that does nothing**

It is possible for a line in `~/.claude/keybindings.json` to be valid and yet produce no response when its key is pressed. Claude Code has two actions of this kind, both unbound by default. Naming them leaves the configuration file valid, but Claude Code ignores the action. One is `confirm:previousField` in the `Confirmation` context, and the other is the permission dialog action `permission:toggleDebug`.